Each time Andre ships an update to his team's plugin, he unzips his own archive afterward to check that the pull request review skill really made it in.

The upload response can answer that. Create Plugin Version, in the Plugins API available to Claude Enterprise organizations only, returns a PluginVersion object whose `components` array says what the version contains. In an example response, the array has one entry with `description`, `name` and `type`:

```json
"components": [
  {
    "description": "description",
    "name": "review-pr",
    "type": "skill"
  }
]
```

Here the component is called `review-pr` and its type is `skill`. Andre's script can look through the array for that name after each upload. It must also handle null, the value of `components` when the contents were not enumerated, since there is then no list to search.